The `oss-review` skill from the ip-legal plugin in Anthropic's claude-for-legal repository singles out GPL when software is embedded or firmware, that is, shipped in hardware or as closed-system firmware. It describes GPL as especially hard to comply with in that deployment model, pointing to source disclosure, a reproducible build and, in some cases, installation information. Its advice is to plan for this before shipping, not after.